**An inventory agent that only relabels its stored secrets**

An inventory tool's agent tidies stored secrets from its `limited` cloud sandbox. Its developer assumes a simple rename is harmless.

Claude Managed Agents (beta, header `managed-agents-2026-04-01`) lists these vault calls as failing with 403 from such a sandbox:

- Creating or updating a vault
- Creating an `mcp_oauth` or `static_bearer` credential, or updating its `auth`, with no `refresh` block
- Creating an `environment_variable` credential or updating its `auth`
- Creating or updating a credential any other way, even changing only `display_name` or `metadata`

C# and Go spell these `Auth`, `Refresh`, `DisplayName` and `Metadata`; Java and PHP use `displayName`.

With another organization's key, the 403 arrives in stages from December 14, 2026. With the session's organization's key, it starts at a later date. The rename should leave the sandbox even while it works.